A Messages API request that declares the `wait` tool can get a 400 error even on a supported model such as `claude-opus-5-6`. One cause is an organization setting. The error also occurs for a `tool_result` marked `"running"` and for a later result sent for a call that was already answered. These are the parts of Claude's async tools feature, which an organization can't use when HIPAA readiness is enabled.